Double execution is the main hazard of adding reconnect logic to a Claude Managed Agents client (beta) in C#. A custom tool, which runs in the client's code, may have completed while its result never reached the session, and the history then shows the call as waiting. The protection has to exist first and has to survive the client's exit: a durable note of the call's ID ahead of the run, and a durable copy of the output ahead of the send. The ID to store is `ID` on `BetaManagedAgentsAgentCustomToolUseEvent`.